# Timeline of a Zoom User OAuth 2.0 Connection

The Authentication Guide bundled with the Zoom plugin in Anthropic's knowledge-work-plugins repository lays out User OAuth 2.0 as seven steps. In order, they run as follows.

**Step 1.** The user clicks "Connect to Zoom" in the app.

**Step 2.** The app redirects the user to Zoom's authorization URL:

```
https://zoom.us/oauth/authorize?response_type=code&client_id={clientId}&redirect_uri={redirectUri}&state={state}
```

Here `response_type` is always `code`, `client_id` identifies the OAuth app, `redirect_uri` has to match a registered URI, and `state` is a random string that provides CSRF protection.

**Step 3.** The user grants permission.

**Step 4.** Zoom sends the user back to the app's callback with two query parameters, `code` and `state`:

```
https://yourapp.com/callback?code=AUTH_CODE&state=STATE
```

**Step 5.** The app trades the code for an access token. It POSTs form-urlencoded data to `https://zoom.us/oauth/token`, authenticating with a Basic header built from the base64 encoding of `clientId:clientSecret`. The body is:

```
grant_type=authorization_code&code={authCode}&redirect_uri={redirectUri}
```

**Step 6.** With the access token in hand, the app makes its API calls.

**Step 7.** Once the token has expired, the app refreshes it. The refresh request uses the same endpoint, the same Basic authorization, and the same `Content-Type: application/x-www-form-urlencoded` header as the code exchange, with a different body:

```
grant_type=refresh_token&refresh_token={refreshToken}
```